**Collecting IDs before labeling classic projects**

A Claude Enterprise team wants to put `cost_code` labels on its chat-bundling claude.ai projects, known as classic projects, using the beta project tag endpoints of the Admin API. Those endpoints list no projects, so the IDs have to come from elsewhere. One route stays in claude.ai: take a CSV export. The other two are programmatic, through either the Analytics API or the Compliance API. What the team is looking for in each case is an identifier that begins with `claude_proj_`, which differs from the one in the browser's address bar.